**Questions from a principal investigator about Claude Science**

*Can an academic lab get Anthropic's Claude Science at a discount?*
Yes. Access is part of the discounted Claude Team plan for scientists, which is open to active scientists at academic and nonprofit research institutions worldwide. The principal investigator has a specific role, because eligibility is verified through that person. For-profit companies, contract research organizations and industry R&D teams are pointed to the Team and Enterprise plans.

*Will the group have to rewrite its scripts?*
No rebuild is required. Claude Science can read, run and build on Python, R and shell workflows that already exist. A lab's tools, ELNs (electronic lab notebooks) and internal systems connect through connectors, skills and plugins. Anthropic positions the product as a workbench where specialized tools work together.

*What checks the output?*
A background reviewer can look for claims that it is unable to trace to evidence, and it can do so before the researcher sees results. It flags citations that are incorrect, numbers that are untraceable, and figures that disagree with the code underlying them.

*Some lab members use the standalone desktop app. Is the product ending?*
Claude Science is continuing, but it is moving out of the standalone app and into Claude. December 16 is the date when access to the app ends, and for Enterprise the date is January 8. Projects are not deleted. They also do not transfer by themselves, so a user has to take action to move them.